**My Claude Code display is scrambled and half blank. Do I need to restart? Also, can I drop to my shell for a minute without quitting?**

Try `Ctrl+L` before restarting. It forces a full redraw of the terminal, and both your input and the conversation history are kept. Recovering a garbled or partially blank display is what it's for.

To step out to your shell, press `Ctrl+Z`, which suspends the Claude Code process. This shortcut is available on Unix only. When you're ready to return, resume the suspended process from the shell:

```
fg
```